**Q: On my Mac, the Claude Code `Notification` hook with `osascript` does nothing. No banner, no error. I figured macOS would have asked me for permission if that were the problem?**

It won't ask. `osascript` routes notifications through the built-in Script Editor app, and when Script Editor lacks notification permission the command fails silently, with no prompt from macOS. To fix it, run this once in Terminal so Script Editor shows up in your notification settings:

```bash
osascript -e 'display notification "test"'
```

Nothing appears on that first run. Open **System Settings > Notifications**, find **Script Editor** in the list, and turn on **Allow Notifications**. Then run the same command again to confirm that the test notification shows.